Which model, prompt and tools should a summarization call use on the Claude API? The same ones as the conversation being summarized. The call runs on that conversation's model, under its `system`, `tools` and `thinking` settings, and its `messages` array is precisely the one from a request the application has already made. Add `"compaction": {"type": "summarize"}` and raise `max_tokens` high enough to fit a summary, and the call becomes an on-demand compaction request, available in beta as `compact-2026-09-04`.